**Q: My understanding is that S&P Global's funding-digest skill only marks a round as "Notable" when it's at least $100M. Correct?**

No, size is one of six triggers. The funding-digest skill, in S&P Global's plugin in the anthropics/financial-services repository, tells Claude to flag a funding round as "Notable" when any of these describes it:

- The round is $100M or more.
- It is a down round (pricing trend = down).
- It creates a new unicorn, meaning the post-money valuation crosses $1B.
- It shows a significant valuation jump, with post-money at least 2x the last known valuation.
- The company is a repeat raiser, raising again within 6 months.
- The investor syndicate is unusually large.

A $40M down round would therefore be flagged.